**So I've been clicking through the habits checklist from Introduction to Claude Tag, and I can see a few gaps in how we work. Do I have to figure out on my own how to ask Claude for help with them?**

You don't have to write that request from scratch. In the Claude Academy course "Introduction to Claude Tag", the team-habits checklist builds a message for you. Its purpose is to get the habits your team hasn't adopted yet started with you, and you post it to Claude in the channel you were reviewing.

One condition applies: the message is built once every row of the checklist is answered. If you have skipped some rows, go back and answer them. A "no" counts as an answer, and it also shows one thing to try and the lesson that covers it.